The quality director of a multispecialty group is choosing sample encounters for a trial. Her pile includes office visits, surgeries, lab work and scans, plus some notes that might carry performance-tracking codes. She needs to know which kinds are fair tests.

The `procedure-coding` skill in the Claude for Healthcare plugin (repository anthropics/healthcare) lists these areas as covered:

- E/M
- procedures/surgery
- lab/path
- imaging
- medicine services
- HCPCS Level II supplies, devices, observation and screening services
- CPT Category II tracking codes

The last item has a condition: Category II codes are gated to a quality-reporting context. If she wants to see tracking codes in the trial, her samples need that context, and she should not expect them on other encounters. The Level II items require the `hcpcs_codes` connector. The plugin is experimental and intended for evaluation against test or sandbox systems.